**`--allowedTools` and split-pane teammates**

`--allowedTools` is not passed to a split-pane teammate in a Claude Code agent team, so an action allowed by that flag alone isn't pre-approved in the teammate's pane. To approve such actions ahead of time, put the rules under `permissions.allow` in `--settings` when you start the lead session:

```bash
claude --settings '{"permissions":{"allow":["Bash(npm *)"]}}'
```

Those rules cover the lead and each split-pane teammate for that session. Agent teams are experimental and require `CLAUDE_CODE_EXPERIMENTAL_AGENT_TEAMS=1`.